Keiko maintains a nested folder of writing skills for the editors at a publishing house on Claude Enterprise. She wants to upload it from a script and is unsure how the folder structure survives an HTTP request, or whether she can just send one compressed file.

Create Plugin (`POST /v1/organizations/plugins`) in the Claude Plugins API supports both approaches. She can send one `multipart/form-data` part per file, named `files[]`, setting each part's filename to that file's path within the Plugin, such as `skills/review-pr/SKILL.md`. Alternatively, she can send a single `.zip` or `.plugin` archive holding all the files. Either way, the files must include the manifest, `.claude-plugin/plugin.json`, from which the Plugin gets its name. A per-file part in cURL looks like this:

```bash
-F 'files[]=@SKILL.md;filename=skills/review-pr/SKILL.md'
```

Only Claude Enterprise organizations can use the Plugins API; Claude Console organizations and those with HIPAA readiness enabled cannot.